An admin who enrolls a parent organization in Claude centralized management (Enterprise plans) moves SSO, directory sync, and verified domains to admin.claude.com, yet some security controls are still handled inside each child organization by its own admins. One is the IP allowlist, which every child organization maintains separately. The other is session duration, which stays at the child level for the length of the beta.